**`OfContainer` or `OfContainers`? I see both in Go code for the Claude API and can't tell which one is right.**

Both can be, depending on the union and on your SDK version. In Anthropic's Go SDK v2 (Claude API version `2026-10-21`), the beta unions call the field `OfContainer` in the latest version and `OfContainers` in older v2 versions. `MessageCreateParamsContainerUnion` was left out of that rename, so it stays `OfContainers` even in the latest version. For a beta union, a compiler report of `undefined` or `unknown field` is the cue to try the other spelling. There is no constructor named after this field in v2, so the field name is all that you need to update.